**Migration guide: making a Claude agent append-only**

Many agents rebuild their request on every turn. On Claude API models with preserved thinking, such as Claude Sonnet 5.5, that can invalidate earlier thinking and fail the prefix check with a 400 error. Append-only code leaves what was sent intact and adds updates at the end.

**1. Audit what touches assistant turns.** Look for three patterns: a serializer that discards unfamiliar block types or reorders, merges or splits blocks; a filter that skips thinking blocks because they look empty; and a homemade stream parser that loses a thinking block with no text. The SDK's stream helpers keep that block. This Python line is the second pattern:

```python
content = [b for b in content if b["type"] != "thinking" or b["thinking"]]
```

**2. Rework trimming.** Code that drops the oldest turn on every request invalidates the remaining thinking each time, whether or not it adds a summary. If your code keeps doing the trimming, cut seldom and in large steps, and remove the kept turns' thinking or send `"drop_block"`.

**3. Rework branching.** Stop editing the system prompt for a fork. Its instruction belongs in the branch's first new user message, or in a system message after that on a model that accepts one. A conversation with a different history can't inherit thinking and starts from a summary.

**4. Plan the rollout.** Any release that alters the system prompt or tools changes conversations in progress, and this migration can be such a release. Give the updated `system` and `tools` to new conversations, and keep running ones on those of their last successful request. If the release removes a tool or changes an instruction for safety, running conversations get it by appending a system message or a `tool_removal` block, the latter with the applicable beta header.